**Q: I was reading through the connector table for Anthropic's Customer Support plugin, and it looked like mail and file storage both go through Microsoft 365, with no alternatives named. Did I read that properly?**

You did. In the Customer Support plugin, part of the anthropics/knowledge-work-plugins repository on GitHub, Microsoft 365 is the included server for two categories: email, written as the placeholder `~~email`, and cloud storage, written as `~~cloud storage`. Each placeholder stands for whatever tool the user connects in that category. The "Other options" column in `CONNECTORS.md` shows only a dash for both rows, and they are the only two of the plugin's seven categories with no alternatives named. The file's general rule is that any MCP server in a category works.